`ant messages create`, the CLI command for the Claude Messages API, accepts a YAML request. A `thinking` key containing `type: adaptive` and `display: summarized` asks for adaptive thinking with summaries, here from Claude Opus 5.6:

```bash
ant messages create <<'YAML'
model: claude-opus-5-6
max_tokens: 16000
thinking:
  type: adaptive
  display: summarized
messages:
  - role: user
    content: Plan a staged rollout of a new search index.
YAML
```

The Anthropic Python SDK equivalent passes `thinking={"type": "adaptive", "display": "summarized"}` to `client.messages.create`. It then loops over `response.content`, reading `block.thinking` from `"thinking"` blocks and `block.text` from `"text"` blocks.